**Where to find web search and code execution tool support in Terraform**

Support for the web search tool and the code execution tool is grouped in one object by the Anthropic Terraform provider (`anthropics/anthropic`). Within the `anthropic_models` data source, the nested attributes `web_search` and `code_execution` sit beside a read-only `supported` Boolean under `items.capabilities.server_tools`. The similarly named `items.capabilities.code_execution` answers a different question: whether code the model runs in that tool can call the request's other tools. Even a supported tool may be refused for an organization, as happens when an admin disables web search.

```
items.capabilities.server_tools.supported
items.capabilities.server_tools.web_search
items.capabilities.server_tools.code_execution
```